An expense tool's gateway logs which agent filed each reimbursement, and the product owner also wants to see which employee started the session. She suggests treating that name as the employee's sign-off on the payment.

Self-hosted Claude Managed Agents can supply the name but not the sign-off. With single sign-on, the agent identity token of a tool call, a short-lived JWT that the server signs to name the agent, can also name the caller that created the session. That information is in the `actor_sub` and `actor_iss` claims, which the gateway can read after verifying the token.

`actor_sub` doesn't mean the caller approved the call, because the model chooses each call. The log can record who created the session, while a payment sign-off has to come from somewhere other than this claim. Some tokens, such as those of tool listings, can lack `actor_sub`.